Placement of `cache_control` markers, which mark breakpoints for prompt caching on the Claude API, is a design task and should not be improvised. Four things guide it. The prefix-match invariant means the cached prefix has to stay byte-stable across requests. Inputs are classified by stability, meaning how often they change. Established breakpoint patterns are followed: for agent loops, one explicit breakpoint on the static prefix plus top-level automatic caching for the tail. Known anti-patterns are avoided, such as dynamic content sitting above a breakpoint.